Code with Claude: Extended Tokyo was an Anthropic event scheduled for 11 June 2026 in Tokyo. Anthropic set it up as a second event alongside Code with Claude, intended just for independent developers and early-stage founders. The announced program consisted of founder stories, builder deep-dives and laptops-open workshops, with the workshops coming from Anthropic's Applied AI team.